**I've been told that tweaking thinking settings only affects cached messages and never the cached tools or system prompt. Can I rely on that?**

Not on every model. In Claude API prompt caching, changing thinking parameters always invalidates the messages cache, so that part of what you heard is correct. Whether the tool and system caches survive depends on the model: on models that render the thinking configuration ahead of the tools and system prompt, those two caches are invalidated as well.

This follows from the prefix structure of the cache, ordered `tools` → `system` → `messages`, where a change invalidates whatever comes after it. If the thinking configuration is placed in front of the tools and system prompt, altering it affects them too. Check how your particular model handles it before assuming the tools cache is safe.